A runbook author at a chain of language schools is cataloguing failures and finds one whose long sentence mentions a parent organization. This is the entry for that response from Claude Platform's Compliance API.

- **Status:** 400 Bad Request
- **Type:** `invalid_request_error`
- **Code:** `api_key_not_restricted_to_organization`, in `error.details.error_code`
- **Message:**

```text
The Compliance API is on for this organization and off for its parent organization, and this key is not restricted to this organization. Create a new key restricted to this organization.
```

The text names both the state (on here, off for the parent) and the action. It arises in a linked Claude Console organization with Enterprise Frontier Safeguards, and the action is to create a new Console Admin API key in that organization and resend. The sentence can go into the runbook verbatim, but alert rules should match the status, type and code, since wording might change.